**The Claude Tag reply footer**

The footer on a Claude Tag reply in Slack names the Claude model that handled that reply. Each reply comes from a single model, and a user picks it by asking Claude in plain language, just as they would hand over any other task. After requesting a different model, the user can read the footers to confirm that the switch took effect. Choosing a model this way is part of Claude Tag, which is offered on Team and Enterprise plans.